Suppose a product team is deciding what users read while Claude works through a Messages API request. Wanting just the notes that come between tool calls leads to progress updates. Wanting users to follow the reasoning leads to a summary of the thinking. Wanting a brief line on the current task, with the reasoning kept out of view, leads to thinking titles, a beta streaming feature. The last two can't be combined in one request, because each thinking block's summary is replaced by its titles.